The tool acceptance rate for Claude Code is `accepted / (accepted + rejected)`, worked out separately for each tool type from the `tool_actions` counts in a Claude Code Analytics API record. The tool types are Edit, MultiEdit, Write and NotebookEdit. Consider this entry:

```json
"edit_tool": {
  "accepted": 45,
  "rejected": 5
}
```

Here the total is 50 proposals, and 45 / 50 gives an acceptance rate of 90 percent for the Edit tool.